Fully retiring a Google Cloud identity from Claude Tag means cleaning up in Google Cloud as well as in Claude's admin settings. So that Google no longer extends trust to the identity, you have two options: remove the IAM bindings, or delete the workload identity provider. Next, review any VPC Service Controls rules that were created for this identity. Rules still in use by something else should stay, and the unused ones should go.